Where are the stock counts? A furniture maker's developer logs each warehouse lookup Claude performs and expects the returned quantities alongside, yet her log shows only the search terms.

She is reading tool call frames from Inference hooks, a feature restricted to Claude Enterprise organizations. Such a frame lists Claude's tool calls for a verdict and contains each call's arguments, never its result. A result reaches her server only if it is sent back to Claude in a later prompt frame, normally inside a `tool_result` block. In Claude Code and Cowork, a result arriving while Claude is busy with something else can come in a `text` block of a `user` message, so she should read those blocks too.

Her log will still have gaps. Some results are swapped for a placeholder or left out. Some tool calls might be omitted as well, and a response containing only such calls produces no tool call frame.